Dana is writing a mod for Claude Code that needs a "refresh panel" tool on her team's MCP server. The server's author marked that tool for app use only, so that the model isn't offered it. Dana had considered asking for a duplicate tool without the marking just so her code could reach it.

A duplicate isn't needed. Claude Code 2.1.353 (December 18, 2026) added an option for Mods: `$.mcp.call` accepts `{ asApp: true }`, which lets a mod call MCP tools marked app-only. Such a tool carries this marking:

```text
_meta.ui.visibility: ["app"]
```

Dana passes `{ asApp: true }` when her mod uses `$.mcp.call` on the refresh tool. App-only tools stay hidden from the model, so her mod can call the tool while the model's view of the server is unchanged.